# Troubleshooting slash commands in the Claude Agent SDK

A command runs when the prompt string passed to `query()` starts with `/<name>`. These entries apply to the TypeScript and Python SDKs.

### Claude replied in prose and the command never ran
The name matched neither a command in the session nor a built-in Claude Code command, perhaps because of a typo. That case does not fail the query. Claude Code forwards the prompt to Claude as an ordinary message, adds a note that the command didn't run, and returns Claude's reply at the cost of a model turn.

### The result is `Unknown command: /<name>`
Claude Code versions before v2.1.274 answered an unmatched name this way, without a model turn.

### The result is `/theme isn't available in this environment.`
The name is a real built-in Claude Code command that this session doesn't offer. The message comes back as the result, and no model turn is spent.

### A skill ran although the `skills` list omits it
This is expected. Dispatch by name is independent of the `skills` option, so `/<name>` runs any user-invocable skill, listed or not.

### `/compact` has nothing to act on
Commands that work on conversation history need prior messages. Hold a conversation first, then send the command in that same conversation.

### The query ended with an error result instead of `success`
One cause is the turn limit. A command that reaches `maxTurns` (TypeScript) or `max_turns` (Python) ends the query with an error result. Either raise the limit enough for the work to finish, or wrap the `query()` loop in `try`/`catch` (TypeScript) or `try`/`except` (Python).